Interleaved thinking, in which Claude reasons between tool calls, is part of adaptive thinking in both the Messages API and Managed Agents. The two products differ in how it is turned on. The Messages API has it on by default. Managed Agents has it always on, since Managed Agents itself sets adaptive thinking. Claude Opus 4.5 and Claude Haiku 4.5 are exceptions: they interleave only in the Messages API, with the deprecated extended thinking and a beta.